Mei-Ling, a systems administrator, is writing an inventory of what her company's Claude backup holds. The company's Primary Owner gave her the downloaded file, and one row on her checklist reads "attestation data from the security center." She can't find anything to match it and wonders whether the download was cut short.

The file is Claude's organization data export, which Primary Owners of Team and Enterprise plans start from Organization settings > Data and privacy. It holds the organization's conversation data and user data. Security center attestation data is not part of it, so running the export again won't make those records appear. Mei-Ling can mark that row as excluded. The Word, Excel, PowerPoint, and PDF files that Claude creates are also left out of the export, so she can mark them the same way.